**`client.beta.agents.create` with a custom tool under `auto` (Python)**

`client.beta.agents.create` creates a Claude Managed Agents (beta) agent in the Python SDK, and its `tools` list can hold a custom tool with its own permission policy. Here the `claude-opus-5-6` agent "Support Agent" has `add_ticket_note` set to `auto`, so the server evaluates each call. Your application must act on each outcome.

```python
agent = client.beta.agents.create(
    name="Support Agent",
    model="claude-opus-5-6",
    tools=[
        {
            "type": "custom",
            "name": "add_ticket_note",
            "description": "Add an internal note to one support ticket and return the note ID.",
            "input_schema": {
                "type": "object",
                "properties": {
                    "ticket_id": {"type": "string", "description": "The ticket ID"},
                    "note": {"type": "string", "description": "The text of the note"},
                },
                "required": ["ticket_id", "note"],
            },
            "permission_policy": {"type": "auto"},
        },
    ],
)
```